Kwame is packaging his company's Claude Code shortcuts as a plugin. They need to find scripts inside the plugin's own folder, work alongside an agent, and reject bad input. He wants to know whether Anthropic's guidance on these topics is finished or still planned.

The README of the command-development skill, in the plugin-dev toolkit of anthropics/claude-plugins-official, marks three enhancements as completed. The first is plugin command patterns, covering the `${CLAUDE_PLUGIN_ROOT}` environment variable, discovery and organization. The second is integration patterns, which deal with coordinating agents, skills and hooks. The third is validation patterns: input, file and resource validation, plus error handling.

These line up with Kwame's three needs. The README describes the reference file `plugin-features-reference.md` as covering all three areas, and `plugin-commands.md` as holding 10 plugin-specific command examples.